# FAQ: the Skill tool and permission rules in Claude Code

**What is the Skill tool?**
It is the tool through which Claude invokes skills in Claude Code. Permission rules refer to it as `Skill`.

**Can Claude run built-in commands through it?**
A few of them. `/init` and `/security-review` are among the built-in commands available through the Skill tool, whereas others, `/compact` for example, are not.

**How are all skills switched off for Claude?**
In `/permissions`, add the bare word `Skill` to the deny rules, which denies the tool.

**A skill synced from claude.ai also shows up as a plugin through Claude Desktop. Does blocking it take two rules?**
One deny rule is enough. `Skill(anthropic-skills:deploy)` names the synced skill and also blocks it when Claude Desktop delivers it to a session as a plugin. Going the other way, the plugin form `Skill(deploy:deploy)` also blocks the synced skill.

**Do allow rules stretch across names like that?**
They don't. An `allow` rule is matched only against the skill's own name and the name in Claude's invocation. To approve a synced skill with no prompt, use the name in its `Use skill` prompt. `Skill(anthropic-skills:pdf)` covers the synced `pdf` skill, and `Skill(anthropic-skills *)` covers every synced skill in the reserved `anthropic-skills` namespace.

**Would the shorter `Skill(anthropic *)` work?**
It wouldn't cover `anthropic-skills:pdf`, since a prefix outside the namespace doesn't match names within it.

**How is a skill from an MCP server approved?**
Through a rule set for its server. An `allow` rule for the skill's name can't skip that prompt.